**The starter repo I cloned uses `claude-sonnet-5`. Is that the newest Sonnet, or is the repo behind?**

The repo is behind. Claude Sonnet 5.6 is the current Sonnet model, and Claude Sonnet 5, the model that `claude-sonnet-5` identifies, is its legacy predecessor. Nothing is broken, because Claude Sonnet 5 is still available and you can keep using it. Anthropic's advice, though, is to consider migrating to Claude Sonnet 5.6. The Claude Sonnet 5.6 migration guide has a part written for people coming from Claude Sonnet 5, and it describes what changes between the two models. Read that part before you update the repo.